**Can outcome evaluations give me progress checks during a long workflow?**

*I send `user.define_outcome` to my Claude Managed Agents (beta) session and hoped evaluations would fire periodically as the dynamic workflow run moves along.*

They won't serve that purpose. In a session with an outcome defined, no evaluation starts while a workflow run is running. What can start one is the agent's turn on the run's ending notice. That notice is what the server sends the agent after `workflow_run.status_ended`; it isn't an event on the stream, although the events of the agent's turn are.

During the run, the phase events tell you which phase of the workflow is open, though not whether that phase's work finished.